**Q: Listing batches in the Claude API: oldest first, so my latest one is at the end?**

No, the order is the reverse. In the beta Message Batches API, the list endpoint returns the most recently created batches first, so your newest batch appears at the start of the list:

```
GET /v1/messages/batches
```

The call lists all Message Batches within a Workspace, where a Message Batch is a batch of Message creation requests sent together. The path has no batch ID in it. If you want one specific batch and already know its ID, retrieve it with `GET /v1/messages/batches/{message_batch_id}` instead.